Fifth Dimension appears as a customer example in Anthropic's October 27, 2026 article "Manage costs and demonstrate ROI for Claude Code on Google Cloud." According to the article, the company's engineers universally used Claude Code on Google Cloud. Combined, they were writing over 300,000 lines of code a month, with a 98% acceptance rate.